A maintainer of a university's course-registration software runs two kinds of security checks through AWS: one on each proposed change and one over the whole codebase on a timetable. He asks how long each sign-in should be allowed to last.

The Claude Security plugin's GitHub Action on Amazon Bedrock uses two figures. For the pull request workflow, the IAM role's maximum session duration is 4 hours, and the sign-in step sets `role-duration-seconds: 14400`. For the scheduled scan workflow, the maximum is 6 hours and the value is `21600`. Since he uses the scheduled sample, he sets the role's maximum to 6 hours.

```yaml
      - uses: aws-actions/configure-aws-credentials@v4
        with:
          role-to-assume: ${{ vars.AWS_ROLE_TO_ASSUME }}
          aws-region: us-west-2
          # In the scheduled workflow: 21600.
          role-duration-seconds: 14400
```

The numbers matter because a scan that runs longer than `role-duration-seconds` fails.